Connections from `mcp-proxy`, the stack's own proxy, to your MCP servers follow a different path from the traffic bound for Anthropic in a Claude Enterprise MCP tunnel deployment. Only the Anthropic-bound connections go through a forward proxy configured for the tunnel. Your network team has to allow those connections in every case, including when no TLS interception takes place. Interception adds further settings on top of this baseline forward proxy requirement.